**How to edit, approve or read a plan with Claude Code hooks**

Before Claude leaves plan mode, Claude Code's `ExitPlanMode` tool presents the plan and asks the user to approve it. Claude writes the plan to a file first. A hook, meaning a handler that Claude Code runs automatically around the tool call, receives `plan` (the Markdown content) and `planFilePath` (the file's path) in `tool_input`. Do not build on `allowedPrompts`, which is deprecated: Claude Code accepts the field and ignores it.

**Change the plan.** In a `PreToolUse` hook, write your edits to the file at `planFilePath`. When your hook's `tool_input` has that field, Claude Code re-reads the file after your hooks run and disregards the plan content and path in `updatedInput`.

**Skip the approval prompt.** In a `PreToolUse` hook, allow the call and set `updatedInput` to the tool input you received:

```json
{
  "hookSpecificOutput": {
    "hookEventName": "PreToolUse",
    "permissionDecision": "allow",
    "updatedInput": {
      "plan": "## Refactor auth\n1. Extract...",
      "planFilePath": "/Users/.../plans/refactor-auth.md"
    }
  }
}
```

**Read the plan afterward.** Use a `PostToolUse` hook, which runs after the tool. The content is in `tool_response.plan` and the path is in `tool_response.filePath`.

**Check that the tool gets called.** When `/plan` opens a sidebar, Claude carries out the plan without calling `ExitPlanMode`. If a hook in a settings file or in a plugin's `hooks/hooks.json` names `ExitPlanMode` in its matcher when the session starts, `/plan` enters plan mode instead. If you review plans another way, such as with a skill's hook, a `*` matcher or a permission rule on `ExitPlanMode`, turn off the sidebar.